**Reading a narrow margin between two cache strategies**

Two setups that send no different requests should cost about the same, but Anthropic recorded up to 23% between such a pair inside one run on Claude Sonnet 5.5. One used the ordinary 5-minute prompt cache. The other added keep-alive refreshes, of which there were none to send because the session had no pauses. A margin of a few percent between the 5-minute, 1-hour and keep-alive results therefore cannot be treated as a definite effect. The limiting factor is sample size: three sessions per cell, or two for 6-minute pauses.